**Are there legitimate cases where two Claude models in one conversation can have different system prompts without tripping the prefix check?**

Two. The prefix check compares a replayed thinking block with the conversation that preceded it, and it passes or is skipped in these situations:

- The other model's thinking blocks carry no conversation record, so a different `system` or tool set does not fail them. This was observed with Claude Opus 5.
- The current model cannot read the other model's blocks. Unreadable blocks are dropped and never prefix-checked.

Outside these cases, when both models run the check and one reads the other's blocks, a per-model prompt or tool set is a break. Even where it passes, keep each model's own prompt unchanged across its turns.